An energy consultancy wants weekly reports on 800 commercial buildings. For each one, Claude has to read a utility's tariff page, run calculations on meter readings and pull records from an outside system. The developer assumes that the cheaper overnight mode handles plain text only, so he runs everything live at full price.

He can move the job to the Message Batches API, which processes Messages requests asynchronously at a 50 percent lower cost. Requests inside a Message Batch can use every server tool:

- web search
- web fetch
- code execution
- MCP connectors
- advisor
- tool search

The batch worker runs the same server-side agentic loop as the synchronous Messages API, so the page reading, the calculations and the connector calls all happen within a batch request. His results handler should still check for `stop_reason: "pause_turn"`, which marks a turn that did not complete and can be continued.